**Claude mistakes an async result for another tool's output**

If Claude reports odd text in a server tool's output and then waits, check when your late result was sent. A late result is one supplied for an earlier async tool call. The Claude Messages API raises no error when it accompanies a paused response that has an unfinished server tool or MCP connector call, but this misreading is possible. The safer order is to resend the paused response alone, without any `user` message, and deliver the late result after an unpaused response. Paused responses have the `stop_reason` value `pause_turn`.